Sergei's prototype sorts support tickets into teams, but when a reply looks off he cannot tell whether the sorting or the answering went wrong. All he sees is the final text.

The Python `route` function in the Claude Cookbook recipe "Basic workflows" (December 19, 2024) makes the decision visible. For each ticket it prints the available routes, a "Routing Analysis" with the model's reasoning, and the "Selected route", and only then returns the specialized prompt's response. The relevant lines:

```python
print(f"\nAvailable routes: {list(routes.keys())}")
route_response = llm_call(selector_prompt)
reasoning = extract_xml(route_response, "reasoning")
route_key = extract_xml(route_response, "selection").strip().lower()

print("Routing Analysis:")
print(reasoning)
print(f"\nSelected route: {route_key}")

selected_prompt = routes[route_key]
return llm_call(f"{selected_prompt}\nInput: {input}")
```

`routes` maps team names to prompts, `selector_prompt` asks for `<reasoning>` and `<selection>` XML tags, and `llm_call` and `extract_xml` are helpers imported from the recipe's `util` module. This is sample code, not production code.